`ZoomSDKRendererDelegate.h` is the header for the class that receives video frames in the Zoom plugin's raw video capture guide for the Windows Meeting SDK. It pulls in `<windows.h>` and two Zoom SDK headers, `<rawdata/rawdata_renderer_interface.h>` and `<zoom_sdk_raw_data_def.h>`, next to some standard C++ headers. It then brings the SDK's names into scope with a using directive for `ZOOM_SDK_NAMESPACE`.

```cpp
#pragma once
#include <windows.h>
#include <cstdint>
#include <rawdata/rawdata_renderer_interface.h>
#include <zoom_sdk_raw_data_def.h>
#include <fstream>
#include <iostream>

using namespace ZOOM_SDK_NAMESPACE;
```